`api.anthropic.com` is the destination of `setup`, the setup component in a Claude Enterprise MCP tunnel stack, and it is reached on 443 TCP. The connection is made on each run that uses a setup token. A first deployment is one such run. Replacing the certificate authority (CA) later counts as another, so the outbound rule for this hostname has to be in place at that time too.